Activities of type `org_security_control_attestation_updated` are how the Activity Feed in Anthropic's Compliance API logs changes to attestations, the values that an organization records for its security controls on the Security posture page. An integration can ingest these activities into a security information and event management (SIEM) system. Coverage is incomplete, because some changes never produce an activity. Finding no activity for a control therefore does not establish that its attestation stayed the same.